Support for OTLP (the OpenTelemetry Protocol) is the test of whether an observability tool can take in Claude traces. The tool does not need to be an Anthropic partner. When it accepts OTLP, it can receive OpenTelemetry traces of Messages API requests, tool uses and Claude Managed Agents sessions from the Claude API and the Anthropic SDK. Each trace records one request in full and consists of spans, the individual steps such as a model request or a tool use.